`client.beta.environments.work.stats(environment_id)` is the SDK call that reports on the work queue of a Claude Managed Agents self-hosted environment, the queue that your workers poll. The REST form is `GET /v1/environments/{id}/work/stats`, and the CLI form is `ant beta:environments:work stats`. This beta control-plane call uses `x-api-key` and the `managed-agents-2026-04-01` header, and should run outside the worker host. In Python:

```python
import anthropic

client = anthropic.Anthropic()
stats = client.beta.environments.work.stats("env_...")
```